The Form Completion Assistant use case in the partner-built Zoom plugin (anthropics/knowledge-work-plugins) ends with six next steps for adopting co-browsing form assistance:

1. Identify high-abandon forms in the application.
2. Review the privacy requirements for the industry.
3. Set up an auth server using JWT authentication.
4. Integrate the customer SDK.
5. Train support agents on co-browsing and privacy controls.
6. Measure results and iterate based on analytics.